`thinking-binding-controls-2026-08-01` is the beta value that lets a Claude API token counting request use `prefix_mismatch_behavior`. That setting, nested under `thinking.block_binding`, decides how the API handles a thinking block whose earlier conversation content has changed since Claude produced it. Messages requests need the identical header for the setting, so token counting introduces no separate beta. Send the header:

```text
anthropic-beta: thinking-binding-controls-2026-08-01
```

and pair it with the setting, keeping `type` as `"adaptive"`:

```json
{
  "thinking": {
    "type": "adaptive",
    "block_binding": {
      "prefix_mismatch_behavior": "drop_block"
    }
  }
}
```

The API does not remember the setting between requests.